# Worked Example: Scoring a Baseline Meal Plan Prompt

This example follows one evaluation in Claude Academy's "Claude with Amazon Bedrock" course, in Python, from prompt function to report. The task is a one-day meal plan for an athlete, and the tool is the course's `PromptEvaluator` class, which handles dataset generation and model grading.

```python
evaluator = PromptEvaluator(max_concurrent_tasks=3)

def run_prompt(prompt_inputs):
    prompt = f"""
    What should this person eat?
    
    - Height: {prompt_inputs["height"]}
    - Weight: {prompt_inputs["weight"]}
    - Goal: {prompt_inputs["goal"]}
    - Dietary restrictions: {prompt_inputs["restrictions"]}
    """
    
    messages = []
    add_user_message(messages, prompt)
    return chat(messages)

results = evaluator.run_evaluation(
    run_prompt_function=run_prompt,
    dataset_file="dataset.json",
    extra_criteria="""
    The output should include:
    - Daily caloric total
    - Macronutrient breakdown  
    - Meals with exact foods, portions, and timing
    """
)
```

The function `run_prompt` is the piece under test. A test case's inputs arrive as `prompt_inputs`, the f-string fills them into the prompt text, `add_user_message(messages, prompt)` adds that text to an empty message list, and the response from `chat(messages)` is returned.

That function is handed to `run_evaluation` as `run_prompt_function`, alongside `dataset_file="dataset.json"` and the extra criteria. The method then compares the prompt's output against the expected criteria.

The evaluation produces `output.html`, a report to open in a browser. For each test case it shows the score, the reasoning and the output the prompt actually generated.

In the course's own report for this prompt, which covered 50 test cases, the average score was 2.3 out of 10 and the pass rate was 0.0 percent. Low scores are expected for an initial prompt. The 2.3 serves as the baseline from which later versions of the prompt improve.